A comic-book scripting tool removes repeated strings from its list of backup models before each call, so its developer is surprised by this 400 `invalid_request_error`:

```text
`fallbacks[{index}].model` '{entry}' duplicates an earlier entry in the fallback chain.
```

The list feeds server-side fallback, the beta that retries a refused request on another model (header `server-side-fallback-2026-07-01`, on the Claude API and on Claude Models on Google Cloud (Anthropic managed)). The API's duplicate check concerns the model that each entry resolves to, and two entries that end up at the same model are rejected. The message's `{index}` and `{entry}` point to the later entry of the pair. Deleting either one of the two from `fallbacks` makes the list pass this check.